**An endpoint changed in a service that has a claude-tag-plugins plugin. I think I may need to edit two places, and retest if I touch a script. Do I have that right?**

You do. For an API endpoint change to an existing plugin in anthropics/claude-tag-plugins, the contributing guidelines tell you to update the relevant `references/*.md` file and also `SKILL.md`, the plugin's connection guide and core operations, if the operation is documented there. When `SKILL.md` doesn't cover that operation, the reference file is what needs the edit. Script changes have their own rule: test them against the real service before you open the pull request.